The `claude` binary inside a Claude apps gateway container image has a single dynamic dependency, a C library. The image supplies glibc for the `linux-x64` and `linux-arm64` builds, or musl when the downloaded build has the `-musl` suffix. No other dynamic libraries have to be added for the binary to run.